After setting an AWS region for his terminal session, a consultant notices that his requests to Claude still don't go through AWS. An API key exported in his shell startup file months ago is the cause.

The Anthropic CLI (`ant`) ranks its sign-in settings. Version 2.15.0 (2026-12-01) added `--bedrock-region` (`ANTHROPIC_BEDROCK_REGION`) for sending requests to Amazon Bedrock, and it gave these settings precedence over the region:

- `ANTHROPIC_API_KEY`
- an auth token
- a profile named with `--profile`
- federation
- Google Cloud, AWS and Foundry settings

The command `ant auth status` shows which one is in use. The consultant clears the key and checks again:

```sh
unset ANTHROPIC_API_KEY
ant auth status
```

If another item on the list is still set, it also wins over the Bedrock region.